Multiagent orchestration brings several agents together within a single session of Claude Managed Agents, where it is in beta. One agent coordinates with the others to complete complex work. The agents are able to act in parallel, and each has its own isolated context. This arrangement helps improve the quality of the output, and it can also improve time to completion.